A construction firm's budgeting service has decided that a site engineer, who asked for more Claude Enterprise headroom, may have it. The developer searches the request for the figure the engineer wanted and finds none.

Increase requests in the Spend Limits API carry no requested amount. The admin supplies the new cap when approving, as a string in minor units such as cents. With the Python SDK:

```python
import anthropic

client = anthropic.Anthropic()

increase_request = client.beta.organization.spend_limits.increase_requests.approve(
    "slir_01AbCdEfGhIjKlMnOpQrSt", amount="75000", suppress_notification=True
)
```

`suppress_notification=True` is for cases where your own system notifies the requester. To turn the request down instead, call the deny endpoint, `POST /v1/organizations/spend_limit_increase_requests/{id}/deny`, with the same request ID. Either action needs an Enterprise Admin API key with `write:spend_limits`, in a Claude Enterprise organization; Claude Platform (Claude Console) organizations lack this API.